**I'm about to write the switch statement in my Claude stream handler. Which cases do I need for `content_block_delta`?**

Branch on `delta.type`. In a Claude Messages API stream, `content_block_delta` events can carry these types:

| `delta.type` | Content |
| --- | --- |
| `text_delta` | A piece of text, in `text` |
| `input_json_delta` | A fragment of a `tool_use` block's input, in `partial_json` |
| `thinking_delta` | Thinking content, in `thinking` |
| `signature_delta` | The `signature`, sent as the last delta of a `thinking` block |

Three of these have catches. `partial_json` is a partial JSON string, not a complete object. The `thinking` string is empty when the thinking `display` setting is `"omitted"`. The `signature` must be kept with its block.